"Out of funds, please top up" flashes on screen whenever a nonprofit's donor-letter drafting job goes on hold. The developer assumed that money is the only thing that can halt the agent's bulk work.

That assumption goes beyond what the platform reports. In Claude Managed Agents (beta), the job is a dynamic workflow run, and a paused run is in the state named `idle`. The matching event, `workflow_run.status_idle`, identifies the run through `workflow_run_id` and says nothing about why it paused. Reaching the session budget, the cap on a session's spend, is one example of a cause, but the event alone cannot separate a budget pause from any other.

A neutral "Paused" label is what the event supports. Code that maps states should look for `idle`, since that is the state's name. If the budget was the cause, raising or removing it resumes the run.